**Four Levels of Consequence Compared: claude-code-playground Community Impact Guidelines**

When community leaders of the GitHub repository anthropics/claude-code-playground deem an action a violation of its Code of Conduct, they follow four Community Impact Guidelines to determine the consequence. Each level pairs a community impact (the kind of violation) with a consequence.

| Level | Community impact | Consequence |
| --- | --- | --- |
| 1. Correction | Inappropriate language or other behavior deemed unprofessional or unwelcome | A private, written warning from community leaders; a public apology may be requested |
| 2. Warning | A violation through a single incident or series of actions | A warning with consequences for continued behavior, and no interaction with the people involved for a specified period |
| 3. Temporary Ban | A serious violation of community standards, including sustained inappropriate behavior | A ban from any interaction or public communication with the community for a specified period |
| 4. Permanent Ban | A pattern of violation, including sustained inappropriate behavior, harassment of an individual, or aggression toward or disparagement of classes of individuals | A permanent ban from any sort of public interaction within the community |

The written warning at the Correction level clarifies the nature of the violation and explains why the behavior was inappropriate.

The two middle levels both restrict contact with the people involved for a set time, and both count unsolicited interaction with those enforcing the Code of Conduct as forbidden contact. Under a Warning, the restriction covers community spaces and external channels like social media. Under a Temporary Ban, it covers public and private interaction alike.

They differ in what a breach can bring. Violating the terms of a Warning may lead to a temporary or permanent ban, while violating the terms of a Temporary Ban may lead to a permanent ban.